**How do I get the MCP SDK to send a 5xx when my introspection call fails? I work in both TypeScript and Python.**

Throw from your verifier, the code that validates access tokens for your Model Context Protocol (MCP) server. When token introspection fails and the verifier throws, the client gets a `5xx`. The details differ by SDK:

- **TypeScript SDK:** throw an error that isn't an `OAuthError`.
- **Python SDK:** raise an exception instead of returning `None`.

Use this when the authorization server's introspection endpoint is unreachable or returns an error, including a `401` that rejects your server's own credentials. A `5xx` is the right answer in those cases because a `401` from your server makes the client sign the user in again.